A Zoom App names the capabilities it wants when it calls `zoomSdk.config()`, and some of them may be unavailable in the current Zoom client version. To see which requested capabilities are missing, the Zoom plugin for Claude in anthropics/knowledge-work-plugins, in its zoom-apps-sdk skill, points to the config response itself as a further check alongside `getSupportedJsApis()`. The Zoom Apps SDK reports them in the property `unsupportedApis`, read once `config()` has returned.

```javascript
const configResponse = await zoomSdk.config({
  capabilities: ['getUserContext', 'runRenderingContext'],
  version: '0.16'
});

console.log(configResponse.unsupportedApis);
```